Opus 4.7 defaulted to `"omitted"` for thinking display when version 0.1.65 of the Claude Agent SDK for Python was released, and callers who wanted summarized thinking text needed a way to override that default. The release supplied one that reached the CLI through the `--thinking-display` flag. In Python code, the setting is the `display` field of the `ThinkingConfig` types.